The change in round three of a ski-resort trail advisor was a rule telling the agent when to look up snow conditions. The score rose, yet the tool calls column reads 3.1, exactly as before.

In the claude-api skill's hill-climbing workflow (`/claude-api hillclimb`), which improves a Claude app one eval round at a time, the spot-checks done before the loop started are repeated on every new row before anyone is pointed at the report. They cover the status table in `narrative.md` and, when the full viewer is in use, the Summary tab of `report.html` as well. Each metric and perf column has to be present, plausible and consistent with what the round changed. A lookup rule predicts a shift in tool calls, so a column that stayed still points to a runner bug. The developer treats it that way and holds the row back as a result.